Eligibility list downloads for Enterprise Frontier Safeguards (EFS) go through the API of a Claude Platform organization when a company offers EFS on Claude Platform on AWS or Claude Models on Google Cloud (Anthropic managed). The eligibility list is part of onboarding a customer. The organization used for the download has to satisfy two requirements together: it is approved to offer EFS, and it has accepted the EFS terms. Meeting one of them without the other is not enough.